Whether published material is comprehensive or surface-level, kept current or stale, commented on, shared and linked, multimedia or text-only, and original or rehashed is what the `/competitive-brief` skill checks when it weighs how good content is. The five measures are labeled depth, freshness, engagement, production value and thought leadership. In the marketing plugin from Anthropic's knowledge-work-plugins repository, they make up the Content Quality Assessment, one piece of the skill's content gap analysis methodology.